A discovery attorney faces a long list of documents withheld from production, each with a stated reason. Many entries look routine and some are hard, and she would like to spend her limited hours on the hard ones.

The Privilege Log Reviewer in the `litigation-legal` plugin of Anthropic's Claude for Legal repository does a first-pass review of a privilege log. It makes the obvious calls and raises flags for attorney review. The command is:

```
/litigation-legal:privilege-log-review
```

The flags tell her where to look closely. Claude for Legal plugins are built with conservative defaults on privilege and on subjective legal calls, and every output is a draft rather than a legal conclusion. She still reviews and verifies the log, including the obvious calls, and takes professional responsibility for the final version.